Each dental-lab customer of an order-intake assistant gets a separate worker, and the developer assumes that a bug in one worker can charge only that lab. Then she notices that the deployment script still exports the company's own key to every worker.

Her assumption rests on Linked billing, a feature of the Claude Platform OAuth beta: a linked customer's OAuth access token can bill only that customer. The limit holds only while the token is what authenticates the call. If an API key is sent instead, the Claude API authenticates the request with the key, and the request is no longer restricted to that lab. Any process where `ANTHROPIC_API_KEY` might be set next to a customer's token has this exposure. The fix is to unset `ANTHROPIC_API_KEY` wherever a customer's access token is used.